When a site asks for a one-time sign-in code, Claude can look for it in a connected app such as email and present it for the user to approve, both in Claude Desktop's built-in browser and in Claude in Chrome. The found code then stays in the chat, and in whatever logs contain the chat. Known banks and payment sites are excluded, as are the Google, Apple, Microsoft, Okta, Auth0 and GitHub sign-in services; users can always enter a code themselves. The boolean key that allows this in Claude Desktop on 3P (third-party deployments) is `builtinBrowserSignInCodesEnabled`, supported from 20.10192.0.